**Tool set of background subagents in Claude Code**

Background subagents, which run concurrently with your main conversation in Claude Code, get a smaller built-in tool set than foreground subagents, which block the conversation until they complete. There are two exceptions to the reduction: conversation forks, and foreground subagents that have been resumed. Neither of those is limited to the smaller set.